**Shaping the result or shaping the route in a Claude prompt**

Before adding detail to a prompt, decide whether you want to control the form of Claude's answer or the path that Claude takes to reach it. If the concern is how the finished output looks, the tool is quality guidelines. If the concern is the way Claude gets there, the tool is process steps. Both terms come from the Claude with Amazon Bedrock course on Claude Academy.